A correction typed by a user during a tool loop can go unheeded by Claude Sonnet 5.5 or Claude Haiku 5.5 if the harness relays it as a system message directly after the tool output. Both models are trained to resist prompt injection arriving through tool results and can read that message as untrusted text. Reminders and other harness notices still go in a separate mid-conversation system message following the `user` message, never mixed into one block with the user's words. The correction itself belongs inside that `user` message, as a `text` block after the final `tool_result`.